**Does Claude read my remote "yes" and decide whether to proceed?**

*I approve tool calls remotely through a Claude Code channel based on the `webhook.ts` example. I assumed my "yes abcde" goes to Claude as a chat message.*

It never reaches Claude. With permission relay, the TypeScript example first checks the `X-Sender` header against its allowlist. A body from an allowed sender shaped like `yes <id>` or `no <id>` then goes to Claude Code as a verdict notification:

```ts
await mcp.notification({
  method: 'notifications/claude/channel/permission',
  params: { request_id: 'abcde', behavior: 'allow' },
})
```

A "no" sends `behavior: 'deny'`. The ID is the five-letter code shown in the relayed prompt. Any other body from an allowed sender is forwarded to Claude as a `notifications/claude/channel` event. Channels are in research preview, and Team and Enterprise organizations have to turn them on explicitly.